An editor at a translation agency clicks a pause button while a Claude Managed Agents (beta) agent works through a product catalogue. The backend sends an interrupt, sees the session go idle, leaves its event loop and marks the order as delivered, with half the pages untranslated.

The catalogue job was a dynamic workflow run, a multi-piece task that the agent starts inside a session. A running run keeps the session `running`, but a paused run doesn't. A client loop that breaks whenever the session goes idle can therefore fire while paused runs remain open. A run paused by the client's interrupt is still open, and the work isn't done while it stays paused.

The fix is to track runs separately from session status. The backend records each `workflow_run_id` at `workflow_run.created`, removes it at `workflow_run.status_ended`, and refuses to mark the order delivered while any ID remains, whatever idle events arrive.